At a mobile game studio, every new title gets its own Slack channels for art, QA, and live operations. An engineer keeps a spreadsheet of which tools Claude should reach in each one, and the sheet falls behind whenever a title launches or shuts down.

Claude Tag Bundles suit this work. A Bundle is a named set of access, such as connectors and repositories, with optional instructions for Claude. The Claude Tag API (beta, Claude Enterprise organizations only) manages them in four situations that the studio will meet:

* **Same access in many places:** one Bundle goes on several channels or across a workspace.
* **Automation:** a pipeline grants each team its tools.
* **Taking access back:** detaching the Bundle removes an attachment from a retired channel or workspace.
* **Updating guidance:** the instructions for a set of tools change on the Bundle itself.